After three rounds of interviews, Aisha, who owns a small design agency, has two strong candidates for one role and keeps changing her mind. She is also wondering whether the work needs a permanent employee at all.

SuperMe, a plugin in the Claude marketplace on claude.com, includes a skill for this named `hire-someone`. According to the plugin's listing, it is meant for when the user is hiring, even when the question is casual. The listing offers four examples: "what do I look for in a first salesperson", "interview questions for a senior PM", "two finalists, can't decide" and "contractor or full-time". They range from what to look for in a candidate to the choice between finalists.

Aisha's two doubts correspond to the third and fourth examples. She can select "Add to Claude" on the SuperMe listing, describe the role and the candidates, and ask either question in words as brief as those.